**Q: Am I right that the Zoom Video SDK for Web can tell me whether a device handles HD before I ask for 1080p?**

Yes. `stream.isSupportHDVideo()` checks whether HD video is supported on the current device. The video-rendering guide in the Zoom plugin, a partner-built Claude plugin in Anthropic's knowledge-work-plugins repository, runs that check before attaching video at Full HD:

```javascript
if (stream.isSupportHDVideo()) {
  const hdElement = await stream.attachVideo(userId, VideoQuality.Video_1080P);
}
```

The `VideoQuality.Video_1080P` request happens only when the check passes. This device test is separate from the setup requirement: HD video at 720P or 1080P also needs WebRTC mode, which you enable by passing `webrtc: true` to `client.init()`. In the guide's example, initialization comes first and the device check follows.